**Do I need to split my data Skill into separate sales, finance and HR Skills so a sales question doesn't drag in the other schemas?**

Not for that reason. Agent Skills use on-demand file access, meaning Claude reads only the files that the current task needs. A single Skill can include dozens of reference files, and if the task needs just the sales schema, that is the one reference file Claude loads. The finance and HR schemas stay on the filesystem and cost zero tokens.

This works because a Skill is a directory on a virtual machine. Once the Skill is triggered, Claude reads `SKILL.md` with bash, then uses further bash commands for the referenced files it needs. Make sure the instructions reference each schema file, since Claude accesses bundled files only when they are referenced.